**The Tax or VAT ID option at Claude signup**

The Tax or VAT ID option lets a person record a tax identification number on a paid Claude account while subscribing. It belongs to the signup process for three subscriptions: Claude Pro, Claude Max and Claude Ultra. Not every subscriber is offered it, because its availability depends on the subscriber's location. Two people signing up for the same plan from different places may therefore have different experiences, with one seeing the option and the other not.